**Reusing one agent across many Managed Agents sessions in Ruby**

A production Ruby service that starts Claude Managed Agents sessions while handling requests should not create an agent for each request. An agent persists after it is created and is referenced by ID from then on. The request path only needs the saved ID:

```ruby
session = client.beta.sessions.create(
  agent: stored_agent_id,
  environment_id: stored_environment_id
)
```

In this example `stored_agent_id` and `stored_environment_id` are the application's own variables. The agent ID came from a single `client.beta.agents.create` call made earlier, during setup.